**Mentoring note: two names you will meet when requesting JSON from Claude**

New teammates often ask whether the setting for schema-following JSON is called `output_config.format` or `output_format`. Both names are correct, at different layers.

The purpose comes first. Code that parses Claude's answer can break on one missing field, and careful prompting may still yield invalid JSON, inconsistent types or other schema violations. Structured outputs address this by making responses follow a schema that you supply. JSON outputs are the part that sets the response format.

**The API layer.** A Messages API request body carries the schema next to `model`, `max_tokens` and `messages`:

```json
{
  "model": "claude-opus-5-6",
  "max_tokens": 1024,
  "messages": [{"role": "user", "content": "Categorize this note: the printer is jammed."}],
  "output_config": {
    "format": {
      "type": "json_schema",
      "schema": {
        "type": "object",
        "properties": {"category": {"type": "string"}, "urgent": {"type": "boolean"}},
        "required": ["category", "urgent"],
        "additionalProperties": false
      }
    }
  }
}
```

The schema here has type `object`, names both of its properties in `required`, and ends with `"additionalProperties": false`.

**The SDK layer.** You can skip the handwritten schema and declare a type in your programming language. SDK helpers fill in `output_config.format` and parse the response into that type. In the Python SDK, `client.messages.parse()` accepts a Pydantic model through an argument called `output_format`. The SDK transforms that model's schema, sends it as `output_config.format`, validates the response and returns the parsed model in `parsed_output`.

Write `output_config.format` in a raw request body, and write `output_format` when passing a Pydantic class to `parse()` in Python.